**Comparison: two credential-related failures in a Zoom Meeting SDK macOS integration**

The macOS preflight runbook of the Zoom plugin, a partner-built Claude plugin in anthropics/knowledge-work-plugins, lists the credentials that a Meeting SDK app requires. They are the Meeting SDK app credentials (Client ID and Secret), a backend-generated Meeting SDK signature/JWT (JSON Web Token), the meeting identifiers `meetingNumber` and password, and a ZAK for host start flows when needed. Two branches of the runbook's fast decision tree involve these items, and they point to different ones.

| | 401 or signature errors | UI loads but cannot join |
|---|---|---|
| What is seen | A 401 or a signature error | The interface appears and the join fails |
| Suspects in the runbook | Backend signature claims, time skew, app credentials mismatch | Wrong role, ZAK or password field, or invalid meeting data |
| Related items in the credential list | Signature/JWT, Client ID and Secret | ZAK, password, meeting identifiers |

The first failure directs attention to the backend that generates the signature and to the app's own credentials. Time skew, a difference between clocks, belongs in this group too.

The second failure directs attention to what is supplied for the particular meeting. A developer who sees the interface render and the join fail should inspect the role, the ZAK and the password field, and should also check whether the meeting data is valid.